**Primary thread, added threads, and what persists**

The primary thread of a Claude Managed Agents (beta) multiagent session is its session-level event stream, where the agent that the session runs reports activity. More threads are created at runtime, both when that agent delegates and when a workflow run takes place. A thread belonging to a subagent is persistent: if the session's agent later sends that subagent a follow-up, the subagent still has everything from its earlier turns.